**Q: Sometimes the slash menu in Claude Code highlights the first suggestion and sometimes it doesn't. What's the rule?**

From Claude Code v2.1.236 onward, the top suggestion is highlighted only when the letters you typed after `/` match a command's name or one of its aliases (alternative names for the same command). The match can begin at the start of the name or at a word inside it. Three separator characters, `:`, `_`, and `-`, are ignored in the comparison.

Two examples show the rule at work: `/adddir` highlights `/add-dir` even without the hyphen, and `/new` highlights `/clear` through its alias. A typo gets no highlight, even though close matches remain in the list.